An operations engineer at a streaming service spends his shifts watching the live system for bugs, and he wants problems he would normally spot to flow straight back into planning. The Maintain stage of Anthropic's AI-native SDLC playbook, a guide to the software development lifecycle (SDLC), covers this. Traditionally, humans watch production for bugs. In the AI-native version, agents monitor live deployments instead. Any breached control band is diagnosed and written back into the loop as a new `intent.md`, the human-readable and machine-actionable file that kicks off the development process in the Plan stage. That step turns the lifecycle into a loop, since a production problem becomes the starting artifact for the next round of work. The playbook adds that a product owner reviews and corrects an agent-written `intent.md` before it is committed.